**Two searches, one mailbox, very different numbers**

A bookkeeper doubts that the way a Gmail folder is referred to could change what a search finds, and she wants to see evidence. The Gmail inbox traps guide in Anthropic's Small Business plugin reports a direct comparison, run on the same inbox at the same moment:

| Query | Threads returned |
|---|---|
| `label:Label_2` (the ID for "Leads") | **0** |
| `label:Leads` (the display name) | **201** |

Both queries refer to the same label. The guide adds that `list_labels`, which lists labels and how many messages each holds, showed 219 messages in that label, so it was real and populated. The ID form simply matched nothing, while the display name found 201 threads. On that evidence, the guide tells mail-reading skills to search Gmail labels by display name.